**Does the slash at the end of `path_prefix` matter?**

*Code review flagged my `memories.list` call for a Claude Managed Agents memory store because the prefix had no trailing slash. Nitpick, or real?*

The reviewer is right. `path_prefix` scopes a listing, and the trailing slash keeps similarly named paths out: `"/notes/"` matches `/notes/a.md` but not `/notes_backup/old.md`. The Python call looks like this:

```python
for m in client.beta.memory_stores.memories.list(store.id, path_prefix="/notes/"):
    print(m.path)
```

How far the listing descends is a separate control, the `depth` parameter, which bounds the tree walk. When listing hierarchically, results can include directory-like `memory_prefix` entries as well as memories. Memory stores are in public beta, and the SDK sets their `agent-memory-2026-07-22` header automatically.